**Consumer Health Data Privacy Policy**

The Consumer Health Data Privacy Policy is an Anthropic policy that applies to users who meet two conditions: they are in a US state with consumer health data laws, and they choose to integrate third-party health applications with Claude. Anthropic's main Privacy Policy added a link to it in the update effective January 12, 2026, when the health data policy was new.